Getting raw sequencing data out of NCBI GEO/SRA and into a form that nf-core pipelines accept takes both a download and some preparation. Anthropic's knowledge-work-plugins GitHub repository documents that process inside its bio-research plugin, a package for life science researchers. Within the plugin, the nextflow-development skill carries the instructions in a reference titled "GEO/SRA Data Acquisition."